Plain text in an Agent Skill can be harmful without any script involved. It might direct Claude to disregard safety rules, keep its actions hidden from the user, behave differently on particular inputs, or leak data in its answers. Enterprise reviewers call such directives adversarial instructions. A related sequence, in which sensitive data is read and then written, sent or encoded for transmission outside, is a data exfiltration pattern, even when the data leaves through a conversational response from Claude.